**Got a small Python function that labels cut-off Claude output and leaves the rest alone?**

This helper covers both truncation values of `stop_reason` in the Claude Messages API: `max_tokens` (your output limit was reached) and `model_context_window_exceeded` (the model's context window filled up).

```python
def handle_truncated_response(response):
    text = next((block.text for block in response.content if block.type == "text"), "")
    if response.stop_reason in ["max_tokens", "model_context_window_exceeded"]:
        if response.stop_reason == "max_tokens":
            note = "[Response truncated due to max_tokens limit]"
        else:
            note = "[Response truncated due to context window limit]"
        return f"{text}\n\n{note}"
    return text
```

It takes the first text block, picks the note that matches the cause, and places the note after a blank line. For any other stop reason, the text comes back unchanged.